An archive of orchestral sheet music has an agent that sometimes delegates one tricky score to a colleague and sometimes launches a large batch over hundreds of scans. The admin page mixes all those workers into one list, and the developer wants batch workers grouped together.

Claude Managed Agents (beta) announces each new thread, the isolated event stream in which one agent works, with `session.thread_created` on the session stream. The event carries `session_thread_id`, `agent_name` and `workflow_run_id`.

The last field does the grouping. A dynamic workflow run is the mechanism for work with many pieces, and a thread belonging to one carries that run's id in `workflow_run_id`. Every other thread has `null` there. The admin page can key rows by `session_thread_id`, label them with `agent_name`, nest rows that share a run id, and leave `null` rows at the top level.